# Troubleshooting thinking settings in the Claude Messages API

Thinking behavior differs by Claude model, so a `thinking` value that worked on one model can fail on another. Each entry below starts from a symptom.

**A 400 error follows a request that sets `budget_tokens`.**
The request uses manual extended thinking, the legacy mode written as `type: enabled` with a `budget_tokens` value. Claude 4.7 and later models don't support it. Replace the object with `thinking: {"type": "adaptive"}`, which lets Claude decide when and how much to think.

**A 400 error follows `thinking: {"type": "disabled"}` on Claude Sonnet 5.5.**
The model `claude-sonnet-5-5` rejects the `disabled` type. To stop the thinking that precedes the response, called up-front thinking, send `thinking: {"type": "between_tools"}` with no additional field in the object, and keep effort (set in `output_config`) at `high` or lower.

**The same `disabled` value worked on a different model.**
It is valid on Claude Sonnet 5 (`claude-sonnet-5`). It is also valid on Claude Opus 5 (`claude-opus-5`) and Claude Haiku 5.5 (`claude-haiku-5-5`), provided that effort is no higher than `high`.

**No setting turns thinking off.**
Check whether the model is in the always-on group, where adaptive thinking can't be disabled. The group consists of Claude Sonnet 5.6 (`claude-sonnet-5-6`), Claude Opus 5.5 (`claude-opus-5-5`), Claude Opus 5.6 (`claude-opus-5-6`), Claude Fable 5 (`claude-fable-5`), Claude Fable 5.1 (`claude-fable-5-1`), Claude Fable 5.2 (`claude-fable-5-2`), Claude Mythos 5 (`claude-mythos-5`), Claude Mythos 5.1 (`claude-mythos-5-1`), and Claude Mythos 5.2 (`claude-mythos-5-2`). Close version numbers can mislead here: Claude Opus 5 has an off switch, while Claude Opus 5.5 and Claude Opus 5.6 have none.